**Can I tell who owns a chat and which model it used from the list alone?**

*Hoping to skip extra calls for a report on our Claude Enterprise chats.*

Both appear on every entry in the `data` array of a Compliance API List chats response. `user` holds `id` and `email_address`, and `model` names the model, for example `claude-opus-5-6`. The remaining fields are:

- `id`, shaped like `claude_chat_...`, and `name`
- `created_at`, `updated_at` and `deleted_at`
- `href`, a link to the chat on claude.ai
- `organization_uuid`
- `project_id`, which can be null
- `tags`, an object such as `{"cost_code": "CC-4410"}`

All of this is metadata. Message content requires a Get chat messages call for each chat ID.